When the weather service behind Hana's farm-planning MCP server went down, one of her tools crashed, and another returned only the word "failed". She wants to know what a finished server should do instead.

The quality checklist in the mcp-builder skill's Python MCP guide, from Anthropic's anthropics/skills repository, has two items for this. Error handling must be implemented for all external calls, so each request to the weather service needs it, not just some. Error messages must also be clear, actionable and educational; the checklist's Strategic Design group adds that they should guide agents toward correct usage. A bare "failed" meets none of those marks. When Hana adds the handling, the guide advises catching specific exception types such as `httpx.HTTPStatusError` instead of the generic `Exception`, and centralizing the logic in utility functions.